**`disallowedTools: mcp__reports` and similarly named servers**

In a Claude Code subagent definition, the `disallowedTools` entries `mcp__reports` and `mcp__reports__*` withhold the tools of an MCP server named `reports`. Both entries reach further than that one server. If a second server is named `reports__v2`, its tool names also start with `mcp__reports__`, so the subagent loses all of them too. When only the `reports` server should be withheld, name its tools individually:

```yaml
disallowedTools: mcp__reports__run_query
```